Helping vulnerable workers gain dignity, security and voice is the end point of an approach to AI that puts workers in the roles of builder and governor. In Anthropic's customer case study on the National Domestic Workers Alliance, maker of the Claude-based tool Ask Aya, the idea is stated as "technology built with workers, governed by workers, and connected to the trusted support systems that help some of the most vulnerable workers in our economy build dignity, security, and voice." Those words belong to co-founder and president Ai-jen Poo, who called this the promise of "dignity-driven AI."